**Q: Personal login or server API key: does it matter which one I use to set up a recurring agent run on self-hosted Claude Managed Agents?**

Yes. The credential that creates the scheduled deployment (the agent that runs at set times) determines what its runs can access.

| Created with | What the runs get |
| --- | --- |
| A person's sign-in | Runs act as that person, with the default access of the `user` role |
| The server API key | Runs have an administrator's access |

Two details catch people out. An administrator who signs in personally still produces runs limited to the `user` role's default access. Runs of a deployment created with the server API key also continue after you replace that key, so replacing it doesn't stop them.